`thinking.{type}.display: Input should be 'summarized', 'omitted'` is a 400 `invalid_request_error` about the `display` value in a Claude API request. Either the API doesn't know the value, or the value is `"updates"` and the request lacks its beta. Use one of the two listed values, or send the `thinking-display-updates-2026-08-18` beta to get progress updates. The `"titles"` value has a separate requirement: thinking titles need the `thinking-display-titles-2026-12-01` beta.